A 503 error on a Compliance API request for one claude.ai project can mean that the API couldn't read the project's tags. When the request succeeds, a null check on the tags is unnecessary: the value is always an object, and `{}` covers situations like an organization that isn't eligible for tags or a project that was deleted. Listing projects gives a Claude Enterprise organization no tag data, so reading `tags` takes a call to Get project details.